Reporting format drift and orphan records on top of an unnoticed gap in date coverage sends someone chasing problems that do not exist. A gap between the dates two exports cover makes rows appear unmatched on every key simultaneously, and it accounts for most large mismatch totals. For that reason Anthropic's Claude for Manufacturing plugin has its `data-consolidate` skill examine window overlap first, key shape second and genuine one-sided records last, so that Class 7 (date-window mismatch) is checked ahead of reporting any other class.